**Backslash-only targets in Claude Code's critical-path check**

The critical-path check in Claude Code, which guards protected directories from `rm` and `rmdir`, treats a target consisting only of backslashes as a critical path:

```bash
rm -rf "\\"
```

The rule exists because Git Bash on Windows reads a lone backslash as the root of the current drive. Claude Code applies this check on every platform, not only on Windows.